Switching the sort order partway through a local session transcript, or carrying a cursor over to a second session, breaks pagination in the Compliance API on Claude Platform. The request fails with status 400, type `invalid_request_error`, and the message `The page parameter is not a valid cursor for this request.` A `page` value works only with the session and the `order` that it was issued for. This binding applies on the local session messages endpoint, `GET /v1/compliance/apps/sessions/local/{session_id}/messages`, which serves sessions that run on users' machines.